How was a bill allocated across funds? Which bills are still waiting on approval, and on whom? What was spent by vendor, entity, project, month or quarter? These are questions a user can put to Claude through Ceviche MCP, the read-only plugin that connects Claude to a team's books in Ceviche, a finance operations platform for venture funds and fund administrators.